While writing onboarding notes for a research team, a lab manager wanted one accurate sentence on what gets checked when Claude works in the Claude tab in **Manual** mode. The team's jobs involve running scripts over data files and sometimes splitting work among helper agents.

Both of those fall under the model provider's review. On an LLM gateway deployment of Claude Desktop 19.28495.1 or later, the provider behind the gateway reviews two things in a Claude tab session in **Manual** mode: shell commands, and the sub-agents that Claude starts. The provider's decision on an action is called a verdict. A command that the review flags doesn't run, while a command with no verdict usually does.

The notes should name the tab, since Code sessions in **Manual** mode don't ask for a review of shell commands.